Does using customer-managed encryption keys stop Anthropic from keeping what someone records about a security control in claude.ai? It does not, and the answer is the same with zero data retention for Claude Code or on a HIPAA-ready Enterprise plan. When a person states on the Security posture page that a control is in place, is not in place, or is an accepted risk, Anthropic stores the newest such statement for that control and its comment, if one was saved. That statement is called an attestation.